A platform engineer named Dario launches Claude Code through a wrapper script that passes a `--tools` allowlist. Midway through a session he types `/tui fullscreen` to calm the flashing output and sees:

```text
Cannot switch renderers in this session
```

Switching to fullscreen rendering, a research preview, restarts the Claude Code process. When the session has a restriction that can't be passed to the restarted process, Claude Code declines, prints this message with the reasons, and neither switches nor saves anything.

Such restrictions include launch flags like a `--system-prompt` replacement, a `--tools` allowlist, or `--setting-sources`. They also include deny or ask rules that a hook or SDK permission update added for that session only.

Dario can instead select fullscreen before the session begins by setting `CLAUDE_CODE_NO_FLICKER=1` in the environment when he starts Claude Code.